Sessions that fail to start or lack features after a Kubernetes upgrade of self-hosted Claude Managed Agents can result from a custom sandbox image that has fallen behind the release. The prevention is a step repeated on each upgrade for anyone who builds their own sandbox image. Look at how your Dockerfile differs from `kubernetes/sandbox/Dockerfile` in the new release's archive, and follow that with a rebuild and a push.